**Judging whether multiple requests are worth the effort**

Packing every instruction into one prompt for the Claude API looks like the shorter path, while sending several requests in order can appear to add effort. The multi-step route frequently gives the better output. Deciding between the two comes down to complexity: the developer has to spot the tasks involved enough to gain from being divided into focused steps that follow one another. Those tasks are the candidates for a chaining workflow.